**400 when clearing a Claude Tag setting**

*Q: My reset script sets every Claude Tag setting on a Slack channel to `null` and gets a `400`. Are some values not clearable?*

A: Two stored values can't be cleared through the Claude Tag API (beta, Claude Enterprise organizations only). A request that tries returns `400`:

- The reply mode, which sets how Claude takes part in a channel.
- An environment that's a restricted runner pool. Only some members may use such a pool, and an organization owner chooses it in claude.ai.

One rejected setting also means that none of the settings in the request are stored, so your reset saved nothing. Leave those values out of the payload, which keeps them as they are, and resend the rest.